For a real example of a Claude Code pane whose buttons are bound to keyboard actions and whose scrolling is handled by the mod's own code, look at the pane that `/diff` opens. That pane is drawn by a built-in mod, a plugin whose handlers Claude Code calls in its own process, and it is on in interactive terminal sessions. In `/plugin` it appears as `cc-plugin-diff`. Its public source, tests included, is `diff` in the `mods` directory of the anthropics/claude-code repository: https://github.com/anthropics/claude-code/tree/main/mods/diff.